**Q: I have a memory store called "User Preferences" in Claude Managed Agents on Amazon Bedrock. To archive it, I just put that name in the URL, right?**

No, the URL takes the store's ID. The beta Archive a Memory Store endpoint on Amazon Bedrock has a single path parameter, `memory_store_id`, a string of the form `memstore_...`. A store object carries both an `id` and a `name`, and the `id` is the value you need. For a store named "User Preferences" whose ID is `memstore_01Wf3kQ8tZxB2mVr7HcJ4aNd`, the request line is:

```
POST /anthropic/v1/memory_stores/memstore_01Wf3kQ8tZxB2mVr7HcJ4aNd/archive
```

Confirm that the ID belongs to the store you mean, because archiving is irreversible.